**I built a deck with Claude Slides and figured my coworkers could already see it since we're in the same company. They can't. And can I send it to a client too?**

Being in the same organization doesn't give anyone access, because other people can't open a Claude Slides deck until you share it. Use Share to choose who can open the deck and whether they can view, comment or edit. Anyone you invite needs a Claude account.

The client question depends on your plan. On Team and Enterprise plans, an owner of your organization decides whether you can share a deck outside the organization. If your client can't open the link, you can download the deck and send the file.